**What does the NIH/FDA protocol template in Anthropic's clinical-trial-protocol skill want me to write about rescue therapy?**

The template, FDA-Clinical-Protocol-Template.md, is bundled with the clinical-trial-protocol skill in the anthropics/healthcare GitHub repository, and it covers this topic in Section 6.5.1, "Rescue Medicine". There you list all medications, treatments and/or procedures that may be provided during the study for "rescue therapy". You also give the relevant instructions about administering rescue medications. The list is wider than drugs alone, since treatments and procedures count too. If rescue therapy does not apply to your trial, you keep the heading and note it as not-applicable. Section 6.5.1 sits under 6.5 Concomitant Therapy.